**One endpoint in my app needs a short deadline on its Claude call, but the others don't. Do I have to build a second client?**

No, the Anthropic Java SDK accepts a timeout on an individual request. Build a `RequestOptions` object (from `com.anthropic.core.RequestOptions`), set its `timeout`, and pass it as the second argument after your params. Here `client` is your `AnthropicClient` and `params` is a `MessageCreateParams`:

```java
import com.anthropic.core.RequestOptions;
import com.anthropic.models.messages.Message;
import java.time.Duration;

Message message = client
    .messages()
    .create(params, RequestOptions.builder()
        .timeout(Duration.ofSeconds(30))
        .build());
```

That call gets a 30-second timeout. Other non-streaming calls keep the client's default, which is 10 minutes unless you configured a different one on the builder.